The deal-team-summary skill belongs to the corporate-legal plugin, also called the Corporate Counsel Plugin, in Anthropic's GitHub repository anthropics/claude-for-legal. It takes the findings produced during M&A due diligence and aggregates them into a briefing for the deal team. The level of detail depends on who will read it: leadership receives an exec summary, while the team doing the work receives a working summary. The skill's definition lives at `corporate-legal/skills/deal-team-summary/SKILL.md`.